A finance analyst finally has an AI tool set up and keeps getting asked by colleagues how he did it. Slack's experience suggests writing it down once. In Anthropic's article on how Slack builds human-agent teams, Chief Product Officer Jaime DeLanghe says the push to get product managers (PMs) using Claude "was the most self-organized thing you could possibly imagine." One PM got the developer experience lead to help him get set up, then wrote up a canvas showing what he did and how he did it. Other PMs copied the format, and teams organized workshops and built their own git repos. The article's lesson is to encourage write-ups others can copy: a short "what I did and how" doc turns one person's setup into a team template or skill.